The `Authorization` header carries the API key in the example request for Get Bundle Domain, the Claude API's beta Claude Tag endpoint that returns one Bundle Domain (a network rule of a Bundle). The key is sent as a bearer token: the word `Bearer`, a space, then the key, which the example reads from the `ANTHROPIC_API_KEY` shell variable.

```bash
-H "Authorization: Bearer $ANTHROPIC_API_KEY"
```